**Setting a smaller auto-compact window for a subagent (TypeScript Claude Agent SDK)**

A single subagent can be given a lower auto-compact window, expressed in tokens, with `100000` as the smallest accepted count. This option is for TypeScript users on Agent SDK v0.3.296 or newer; Python's `AgentDefinition` has no such field. The setting is named `autoCompactWindow`, it goes in the agent's definition, and it takes effect when the agent is run as a subagent. The figure below is an example above the minimum.

```typescript
"security-scanner": {
  description: "Scans code for security issues.",
  prompt: "You are a security specialist.",
  autoCompactWindow: 120000
}
```